Schoolwork help that uses regional curricula, entertainment recommendations and summaries of the news are localized tasks that fall outside buying and selling. Latin American users can get help with all three from an AI assistant whose main role is commerce through messaging apps like WhatsApp. In Anthropic's customer case study, these are named as additional abilities of Zapia, the assistant from BrainLogic.